`bash_code_execution_tool_result_error` is the error form of the `content` in a `bash_code_execution_tool_result` block of the Claude Messages API. Its `error_code` field takes one of five values: `invalid_tool_input`, `unavailable`, `too_many_requests`, `execution_time_exceeded` or `output_file_too_large`. The last value is absent from the four codes of `code_execution_tool_result_error`, which otherwise match this list.

```json
{
  "type": "bash_code_execution_tool_result_error",
  "error_code": "output_file_too_large"
}
```